**Streaming, a shorter prompt or a different model: which first?**

With three ideas for a slow Claude API app and no stated priority, sort them by risk. Streaming is meant to leave what the model can do intact, so it is tried first, as a request and display setting. A shorter prompt alters what the model reads, which makes it a loop and output change and places it second. Switching models is a tradeoff, the kind that pays for seconds with dollars, capability or answers, and it is tested last. All three still go through an eval.